`AnthropicBedrockMantle` is the SDK client for accessing Claude in Amazon Bedrock. Requests through this integration identify models with IDs that carry the prefix `anthropic.`, including the trailing dot. The client is documented per SDK language, together with the authentication paths, feature availability and regions that apply to Claude in Amazon Bedrock.